The `putAdditional` methods of the Anthropic Java SDK, which include `putAdditionalHeader()`, `putAdditionalQueryParam()` and `putAdditionalBodyProperty()`, add undocumented parameters to a Claude API request and have two side effects worth knowing. A value passed to one of them can replace something the client itself sets, such as a header. If the same name was already set on the builder, both values can be sent. For security reasons, these methods should receive only trusted input data.